Claude Code uses the orchestrator-subagent pattern, according to Anthropic's April 2026 article on multi-agent coordination. The main agent writes code, edits files and runs commands itself. When it needs to search a large codebase or investigate independent questions, it dispatches subagents in the background, so work continues while results stream back. Each subagent operates in its own context window and returns distilled findings, which keeps the orchestrator's context focused on the primary task while exploration happens in parallel.